**Surely allowing `claude.ai` is enough for importing from claude.ai into Claude Desktop on 3P?**

It isn't. Import from claude.ai, which you turn on in Claude Desktop on third-party (3P) through `claudeAiImport` with `enabled` set to `true`, needs all of these hosts:

* `claude.ai`
* `assets-proxy.anthropic.com`
* `captcha.claudeusercontent.com`
* `hcaptcha.com` and `*.hcaptcha.com`
* `challenges.cloudflare.com`
* `api.anthropic.com`
* `storage.googleapis.com`

Users who sign in to claude.ai with single sign-on also need `api.workos.com`, `auth.workos.com`, and `sso.claude.com`. The in-app **Egress** list can leave these out, so allow them on the perimeter firewall regardless. They're used only while a user signs in and fetches an export in the import wizard; importing an export file that's already downloaded needs none of them.